A technical writer is putting together an onboarding guide for new hires at a software consultancy. The guide has an inventory of the Claude add-ons that the firm uses, and for the one that deals with data grids and spreadsheet calculations she needs to record how many pieces come in the package and what each is called.

That add-on is the Handsontable Skills plugin from the Claude marketplace, and her entry needs two lines, because the plugin includes two skills. The first is named `handsontable` and is for questions about Handsontable DataGrid, a JavaScript data grid with spreadsheet-like UX. The second is named `hyperformula` and is for work with HyperFormula, a headless, open-source TypeScript spreadsheet calculation engine. Both names appear in lowercase under "What's included" on the plugin's listing.